The dcf-model skill, found in the model-builder plugin of Anthropic's anthropics/financial-services repository, tells Claude to divide equity value by diluted shares when calculating the implied price per share. Diluted shares include options, restricted stock units (RSUs) and convertible securities. The skill also names three other adjustments to make between enterprise value and equity value if they are applicable: minority interests, pension liabilities and operating lease obligations.